**Lost messages between Claude Code sessions**

Oversized messages and rapid bursts were two ways for a message between Claude Code sessions to disappear without the sender being told. Release 2.1.235 handled size by rejecting, at the outset, anything too big for cross-session delivery. Release 2.1.236 handled bursts by turning away additional messages when the receiving inbox could not accept them. Both fixes were made to `SendMessage`.